To show how a balance-sheet account moved from its beginning balance to its ending balance, a schedule adds activity and subtracts reversals, with every component tied back to the general ledger (GL). Schedules of this kind are used in month-end close packages. The skill that builds them is roll-forward, included in the Fund Admin plugin from the Claude plugin marketplace.